Standard input/output is the channel used in the most common Model Context Protocol (MCP) setup. In that arrangement, the MCP client and the MCP server both run on the same machine. A typical case is an application server holding the MCP client, which talks in both directions over standard input/output with a GitHub MCP server running locally. Other transports are possible, but this local one is what most setups use.